An admin who wants the Claude Office add-in in Excel but not in PowerPoint has to make two deletions in `manifest.xml`, not one, or the manifest ends up inconsistent. Anthropic's claude-for-msft-365-install plugin identifies both places. One is under `<VersionOverrides>`, where the entire multi-line `<Host xsi:type="Presentation">...</Host>` block must go. The other is the top-level `<Hosts>` list, where the PowerPoint entry is marked `Name="Presentation"`. These are the manifest's two parallel lists of `<Host>` elements, and the file is re-validated after the edit.